In Sofia's monorepo, the payments folder keeps its own `.claude/` directory, and some of its skills, agents and workflows share names with those at the repository root. She wants to know which version Claude Code will use while she edits payments code.

Claude Code 2.1.178 set the rules. Skills in nested `.claude/skills` directories load when working on files there. If a nested skill's name clashes with another skill, the nested one appears as `<dir>:<name>`, so both stay available. Agents, workflows and output styles are resolved differently: when names collide across nested `.claude/` directories, the one closest to the working directory wins. Saving follows proximity as well, since project-scope workflow saves target the closest existing `.claude/workflows/`. For Sofia, clashing skills coexist under distinct names, while a clashing agent, workflow or output style has a single winner.